Four Claude models share one beta requirement for screenshot, mouse, and keyboard control of a desktop: Sonnet 4.6, Opus 4.5, Opus 4.6, and Opus 4.7. They support computer use solely through the earlier `computer_20251124` tool version, and each request must carry its beta header, an opt-in value for features not yet part of the standard API. Bash or text editor tools in the same request need no such header. Note that Claude Opus 4.5 is deprecated on Anthropic-operated platforms. The header these models need is `computer-use-2025-11-24`.